Amazon Bedrock, Claude Models on Google Cloud (Google managed), and Microsoft Foundry are the platforms where zero data retention (ZDR) can cover the whole account, project, or subscription. A company that plans to offer ZDR to its own customers through any cloud platform should contact its Anthropic account team before accepting the ZDR terms, because the team might need to set up access. ZDR shouldn't be assumed to be on there until the team confirms it.